**Q: Weird bug: my PHP middleware closure has an optional third `$logger` parameter, and it's receiving something that isn't my logger. Why?**

The Anthropic PHP SDK fills the third parameter of every middleware on every call. What arrives there is the request's `Anthropic\RequestOptions`, made by merging the client's options with the options of that call. A callable that uses the slot for another purpose has to be rewritten, so supply your logger some other way.

When you do want an option, such as `fallbackState`, declare the parameter like this:

```php
function (RequestInterface $request, \Closure $next, ?RequestOptions $options = null): ResponseInterface {
    return $next($request);
}
```

Read from `$options` but never modify it. All middleware and all retries of that request share the same object.